A new model can stay invisible to a self-hosted Claude Managed Agents server on the `anthropic` provider, even though that provider usually needs no setup for models newer than the server's release. One explanation is a gateway that doesn't serve the model list. Saving an agent then fails with `model is not supported`, and adding a model entry (with `effort_default` set) works around the missing list. To see whether a gateway is involved, look at the server's `ANTHROPIC_BASE_URL` variable.